Lucia, an operations lead learning to build agent tools, notices that the Deal Desk agent has stopped partway through a run and is showing two buttons, yet clicking them does not let it continue. In this Claude Managed Agents workshop, tools with an `always_ask` permission policy are gated: they pause the run and surface Allow / Deny buttons so a person can decide. Resolving that pause is TODO 6, in `app/api/confirm/[id]/route.ts`. The route uses the same call that sends chat messages, this time carrying a `user.tool_confirmation` event:

```ts
client.beta.sessions.events.send()
```

Once she fills in that route, choosing Allow or Deny resolves the gated tool call.